An app that works with custom emoji in Zoom Team Chat has three API endpoints to consider, and the Zoom plugin in `anthropics/knowledge-work-plugins` gives a granular OAuth scope for each, in plain and `:admin` forms. For seeing which custom emojis exist, the resource name is plural: `team_chat:read:list_custom_emojis`. Adding and removing use the singular resource name, so a new emoji needs `team_chat:write:custom_emoji` and a deletion needs `team_chat:delete:custom_emoji`.